In a language-tutoring app, learners chat with Claude at length, wander off for twenty minutes, then reply. The developer notices that the whole conversation is processed afresh after each pause, even though it was marked for reuse.

The default entry in Claude prompt caching, which stores a prompt prefix for later requests, lasts 5 minutes. The 1-hour duration suits prompts likely to be used less often than every 5 minutes but more often than every hour. A long chat whose user might not answer within 5 minutes fits that window, and so does an agentic side-agent that runs longer than 5 minutes. It costs extra and is available on every platform that supports prompt caching. In the Messages API, the developer adds `ttl`:

```json
"cache_control": {
  "type": "ephemeral",
  "ttl": "1h"
}
```